**Q: We're about to build internal tooling on the Claude API's tunnel endpoints. I assume that if Anthropic changes them we get the usual deprecation window first, right?**

No, that assumption doesn't hold here. The Tunnels API, the part of the Claude API that handles MCP tunnels through endpoints such as `GET /v1/tunnels/{tunnel_id}`, is in research preview, and it may change without a deprecation period. You can't count on a stretch of time in which old behavior keeps working alongside the new.

Calls to it need the `anthropic-beta: mcp-tunnels-2026-06-22` header. You can build on the API, but plan your tooling so that a change to a tunnel endpoint is cheap to absorb, for example by keeping those calls in one module.